**Comparing the tool groups in the Papermark plugin**

The Papermark plugin, found in the Claude marketplace at claude.com/marketplace/plugins/papermark, lets people manage their Papermark data rooms and tracked documents from Claude. A data room is Papermark's workspace for deal documents. The plugin's listing names its tools, and those that handle rooms, files and links can be compared by object and by verb.

| Object | Create or add | Retrieve | Delete or detach |
|---|---|---|---|
| Data room | `create_dataroom` | `get_dataroom` | `delete_dataroom` |
| Folder in a data room | `create_dataroom_folder` | `get_dataroom_folder` | `delete_dataroom_folder` |
| Document in a data room | `attach_dataroom_document` | `list_dataroom_documents` | `detach_dataroom_document` |
| Folder | `create_folder` | `get_folder` | `delete_folder` |
| Document | | `get_document` | `delete_document` |
| Document version | `add_document_version` | `get_document_version` | |
| Share link | `create_link` | `get_link` | `delete_link` |

Four objects follow the same create, get and delete pattern: data rooms, data room folders, folders and share links. Folders appear in two sets, one with `dataroom` in the tool name and one without it.

Documents in a data room use different verbs. The pair `attach_dataroom_document` and `detach_dataroom_document` stands apart from `delete_document`, which has no `dataroom` in its name. Versions have their own two tools, `add_document_version` and `get_document_version`.